**Q: Where can I get fast mode for Claude Fable 5.2? Same model ID everywhere?**

Fast mode works with Claude Fable 5.2 in Messages API requests on four platforms: the Claude API, Claude Models on Google Cloud (Anthropic managed), Claude Models on Google Cloud (Google managed), and Claude in Microsoft Foundry. Foundry has two particulars. Fast mode there is offered for deployments hosted on Anthropic, and it has a model ID of its own, `claude-fable-5-2-fast`. Claude Mythos 5.2 has fast mode in Messages API requests too, but check its platform list separately instead of assuming that it matches the one for Claude Fable 5.2.